After an engineering firm moved its Claude Desktop fleet to the slower update schedule, the IT coordinator found three groups that did not slow down or change at all: the Linux workstations, the PCs that installed the app from the Microsoft Store, and several contractors who sign in with Claude.ai.

Nothing is broken in her configuration. The `releaseChannel` key (since version 3.1623.0), which chooses between `stable` (each release as it rolls out) and `staggered` (typically 7 to 14 days behind), has defined exceptions. It has no effect on Linux installs or on Microsoft Store installs. Users who sign in to Claude.ai follow `stable`, unless their organization manages Claude Desktop from the Admin Console.

She can expect `staggered` to apply only outside those cases, and she should plan for the contractors to get each release as it rolls out unless that Admin Console condition is met.